The reader's preferences in the daily-brief quickstart (anthropics/claude-quickstarts, a Claude Managed Agents scheduled deployment) live in a memory store that the agent reads every run and cannot edit. The deployment expresses this in two ways. It sets the access level to `read_only`, and it gives the agent the instructions "The reader's preferences. Re-read them every run. Never write here." Both belong to the `resources` entry in `deployment.md` whose path is `./memory_store_preferences.yaml`.